Every evening Lucía's agent clears a museum's visitor-inquiry queue, and she wants to paste its closing report into the staff newsletter. Her log shows turn numbers and token counts but none of the agent's final words.

With the Anthropic Python SDK's beta tool runner, which drives the tool-use loop and yields one Claude message per turn, the loop variable still holds the last yielded message once iteration ends. The Claude Cookbook compaction tutorial (November 24, 2025, SDK 0.74.1 or later) reads the final response from that message's last content block:

```python
runner = client.beta.messages.tool_runner(
    model="claude-sonnet-4-6",
    max_tokens=4096,
    tools=tools,
    messages=messages,
)

for message in runner:
    pass

print(message.content[-1].text)
```

Here `client` is `anthropic.Anthropic()`, `tools` lists `@beta_tool` functions, and `messages` is the prompt. In the tutorial's run on `claude-sonnet-4-6`, this printed a summary of all 5 processed tickets.